**I expected each connector request to be fetched by its own request ID. What identifier does the TypeScript SDK actually want, and how do I view the requests?**

Connector requests are identified by the directory connector ID. The Anthropic TypeScript SDK reads them through the beta resource `client.beta.organization.connectorRequests`:

```ts
client.beta.organization.connectorRequests.retrieve(directoryConnectorID, { ...params })
// -> BetaConnectorRequest

client.beta.organization.connectorRequests.list({ ...params })
// -> BetaConnectorRequestsPageCursor
```

To look up one request, pass `directoryConnectorID` to `retrieve`, which sends GET /v1/organizations/connector_requests/{directory_connector_id} and returns a `BetaConnectorRequest`. To see the organization's requests, use `list`, which sends GET /v1/organizations/connector_requests and returns a `BetaConnectorRequestsPageCursor`.